A podcast-transcription company changes its agent's settings in Terraform, and the result on Claude Platform isn't what the on-call engineer expected. She has been guessing from the plan output and wants to see the actual traffic between Terraform and the API.

The Anthropic Terraform provider (`anthropics/anthropic`) logs every request and response when the environment variable `TF_LOG_PROVIDER` is set to `DEBUG`. She can turn it on for a single apply and send the log to a file:

```bash
TF_LOG_PROVIDER=DEBUG terraform apply 2> provider.log
```

After the run, `provider.log` holds each request that the provider sent and each response that it received. The provider masks some secrets in those entries, but the redaction is partial. A secret can remain in the file, for example inside an error message, so she reads through the log before passing it to anyone else.